Priya runs pricing at a wholesaler. The discount logic lives only in old code, and she fears that a rewrite will carry over a misreading of it.

The Code Modernization plugin for Claude Code handles this in two steps. `modernize-extract-rules <name>`, where `<name>` is the system's label, writes the business rules as testable Given/When/Then cards. Each card has `file:line` citations pointing into the code, and each is re-checked by a second agent.

Then comes the part that needs Priya. In `modernize-review <name>`, a person confirms or corrects the rules that look wrong, and those answers reach both the plan and the build. If the live pane is on, `/modernize-review-pane` does the same job one card at a time. A discount rule she corrects at this stage informs the later work.